**Q: How do I know when Claude is done browsing?**

With the browser use toolset (`browser_toolset_20260801`) on the Claude API, the task ends when Claude returns a text response to the user instead of further tool calls.

After each round, Claude reads what your application sent back: page text, accessibility trees, screenshots and tab state. If it needs more, it returns additional calls to member tools, the toolset's individual operations such as `read_page` or `left_click`, with `stop_reason` set to `tool_use`. Your application runs those in order and returns their results, just as in the previous round.

A text block alone does not signal the end, since a turn can contain text followed by `tool_use` blocks. Keep the loop going for as long as there are calls to answer.